**I'm writing a model allowlist for a service on Amazon Bedrock (bedrock-runtime) that continues cut-off answers. What belongs in it?**

For Resumable Messages, the beta that lets a long turn pause and finish in a later request, Amazon Bedrock (bedrock-runtime) supports eleven models:

* Fable family: Claude Fable 5.2, Claude Fable 5.1, Claude Fable 5
* Mythos family: Claude Mythos 5.2, Claude Mythos 5.1
* Opus family: Claude Opus 5.5, Claude Opus 5, Claude Opus 4.8
* Sonnet family: Claude Sonnet 5.5, Claude Sonnet 5
* Haiku family: Claude Haiku 5.5

Two conditions apply to all of them. Your calls have to use InvokeModel, because Converse doesn't carry the feature, and it isn't available in AWS GovCloud.